**quote-build, Step 9: the negotiation loop**

The `quote-build` skill in Anthropic's Claude for Manufacturing plugin produces quotes for make-to-order jobs. Step 9 of its workflow covers what happens when the customer comes back with a counter-offer. Claude is told to revise the existing quote in place and to preserve a change record of what moved and why. The skill's position is that "A counter is not a new quote." Treating it as one, the skill says, is how a plant ends up with four versions in circulation and no record of what was conceded.